"One library looks polished, one is catching up, and one seems like a weekend experiment. How do I explain the difference to my students?" asks Mei, who teaches a bootcamp module on the Model Context Protocol (MCP).

The vocabulary comes from the MCP SDK tiers in SEP-1730, a proposal created on 2025-10-29:

- **Tier 1, "fully supported":** the SDK provides a full protocol implementation and is well supported.
- **Tier 2, "commitment to be fully supported":** the SDK is an established implementation actively working toward full protocol support.
- **Tier 3, "Experimental":** the SDK is early-stage or specialized and is exploring the protocol space.

Mei can present these three labels as the design that was accepted. Because SEP-1730 is a Final record that does not reflect later protocol changes, she should send students to the current MCP specification and changelog for authoritative requirements.